**I'm building a chat UI on Claude Managed Agents, and the agent's replies pop in all at once. Can I show the text while it's being written?**

Yes. Add the optional `event_deltas[]` query parameter when you connect to the beta Stream Events endpoint:

```http
GET /v1/sessions/{session_id}/events/stream?event_deltas[]=agent.message
```

With the parameter set, that connection also receives streaming deltas, named `event_start` and `event_delta`, while an event is being produced and before the event itself arrives. The setting applies to the connection on which you pass it.

Deltas are best-effort, so treat them as a preview and avoid assembling your stored transcript from them. The final event, when it is produced, carries the complete content, and you can replace the preview with it.